**I added Priya as a Claude Tag channel manager for our Slack channel, but her name says "Not in effect." What did I miss?**

Her access level doesn't support the role. The channel manager role, which lets someone configure Claude's setup for an assigned channel, is a custom role, and it works only for members on the **Custom roles** access level. In the list behind **Add managers** on the channel's page, anyone added directly who is on another level shows **Not in effect**. Change her level to **Custom roles** on the Members page.

If your identity provider manages access levels, you can't change a level on the Members page. In that case, put her in an identity provider group and map that group to the **Custom roles** level.